# Worked example: reading one Code Artifact record

In the Claude Compliance API, `GET /v1/compliance/apps/code/artifacts` returns Artifact objects in its `data` array. Here is one of them:

```json
{
  "id": "cart_01Tu9VwXyZaBcDeFgHiJkLmN",
  "artifact_type": "code",
  "name": "Team dashboard",
  "organization_uuid": "a1b2c3d4-e5f6-4789-a012-3456789abcde",
  "owner_user_id": "user_01WxYzAbCdEfGhJkMnPqRsTu",
  "published_version_id": "1741803761-9f3a",
  "read_mode": "org",
  "updated_at": "2025-03-14T09:05:17.456789Z",
  "user": {
    "id": "user_01WxYzAbCdEfGhJkMnPqRsTu",
    "email_address": "jane.doe@example.com"
  },
  "versions": [
    {
      "id": "1741803761-9f3a",
      "created_at": "2025-03-12T18:22:41.123456Z",
      "name": "Team dashboard"
    }
  ]
}
```

All ten fields of an Artifact object are visible: `id`, `artifact_type`, `name`, `organization_uuid`, `owner_user_id`, `published_version_id`, `read_mode`, `updated_at`, `user` and `versions`.

*Which Artifact is it?* The `id` is a tagged ID, and in this record it starts with the prefix `cart_`. The title is "Team dashboard", and the type `code` marks a page or site that was not made from an Artifact type.

*Who owns it?* The owner shows up twice. The `owner_user_id` field holds a tagged ID beginning with `user_`, and the `user` object repeats that value as `id` and adds `email_address`. Both fields are null for an Artifact published by an agent session.

*Who can see it, and which version do they get?* A `read_mode` of `org` means that every member of the organization can view it. The `published_version_id` is `1741803761-9f3a`, which equals the `id` of the single entry in `versions`, so that entry is the version a non-owner viewer would render. Each entry has an opaque `id`, a `created_at` and a `name`, and it is metadata only. The content is downloaded with `GET /v1/compliance/apps/code/artifacts/{artifact_id}/versions/{version_id}`.